**Ugh, every time I open a new terminal I have to export my Claude API key again. I guess that's just the price of using the API, since everything needs a key?**

Not everything does. An API key is one way to authenticate to Claude Platform, and there are three others: CLI sign-in, App Attest and Workload Identity Federation.

On a development machine, CLI sign-in is the recommended choice. Install the `ant` CLI and log in (the curl installer covers macOS, Linux and WSL):

```bash
curl -fsSL https://platform.claude.com/install/ant.sh | sh
ant auth login
```

A browser window opens. On first sign-in you pick an organization, if you belong to more than one, and then a workspace. From then on the SDK and the CLI use those credentials automatically, unless `ANTHROPIC_API_KEY` is set. If you sign in inside WSL, run your code there too so it finds the sign-in.